**List the tenant's workloads before choosing an issuer limit**

Start with an inventory of what federates to the Claude API from a Microsoft Entra tenant. If it is only AKS (Azure Kubernetes Service) pods on Entra Workload Identity with default tokens, a limit of `7500` seconds is sufficient. If managed identity workloads, such as an App Service app or a Function, federate from the same tenant, use `86400`, which serves them and the pods alike. Accepting longer-lived tokens means that a leaked one can be exchanged for more time. Either number goes in `max_jwt_lifetime_seconds` on the Anthropic federation issuer.